An owner on a Claude Team or Enterprise plan who looks for a dedicated switch to manage plugin access inside Claude Cowork won't find one. Because plugins are part of Cowork, the admin toggle that enables or disables Cowork for the organization controls them too. It's the **Enable for your organization** toggle in **Organization settings > Cowork**.